**When an agent team is thorough but slow**

A person waiting on a lead agent and its parallel helpers is invisible to them. Neither the time already spent waiting nor the person's patience appears anywhere in the agents' context, so the team favors completeness and speed comes second. Developers who want to change that can begin with the Python starter code in the Claude Cookbook recipe published on September 18, 2026, titled "Multi-agent teams under latency pressure and budgets". It sets up a lead that spawns helpers, runs on `claude-fable-5-1` by default, and draws on Claude's time awareness to get tasks done faster.